**Q: Main agent vs. sub-agent in the Python Agent SDK: who sets up each one, and who calls it?**

You define both, but you invoke only one of them. In the Claude Agent SDK, the main agent is defined through `ClaudeAgentOptions`, and you invoke it by calling `client.query()`. A sub-agent is a worker that you define through `AgentDefinition`, and the main agent is the one that invokes it, using the `Task` tool:

```
Task(subagent_type="...", prompt="...")
```

So the main agent is the one you talk to. A sub-agent starts when the main agent makes a `Task` call, rather than through a `client.query()` call of your own.